An expense-report agent operates a desktop accounting program and also calls a report-writing tool that the team defined itself. To stream that tool at a fine grain, every request has carried an extra beta header. The team moved to Claude Haiku 5.5, declared the `computer_toolset_20260801` toolset for computer use, and still gets a 400 error.

The conflict is the `fine-grained-tool-streaming-2025-05-14` beta header. A Messages API request that sends this header together with a toolset entry returns a 400 error.

The replacement is a setting on individual tools. The team should remove the header and add this field to the definition of each user-defined tool that needs fine-grained streaming:

```json
{ "eager_input_streaming": true }
```

Here that means the report-writing tool, since user-defined tools are the ones that the developer supplies. Tools of theirs that do not need fine-grained streaming can go without the field.